# How to Make a First Get Connector Usage Request

Get Connector Usage is a beta Claude API endpoint that returns connector usage metrics for an organization, sorted by connector name. You need a Claude Enterprise plan and an API key with the `read:analytics` scope.

**1. Send the request.** The API key goes in the `Authorization` header as a Bearer token:

```bash
curl https://api.anthropic.com/v1/organizations/analytics/connectors \
    -H 'anthropic-version: 2026-10-21' \
    -H "Authorization: Bearer $ANTHROPIC_API_KEY"
```

**2. Look at the top level.** The response has two fields. `data` is an array of connector activity rows. `next_page` is an opaque cursor for the following page, and it is null when no more results remain. Treat the cursor as a value to keep intact, without parsing it.

**3. Read the count for each surface.** Every row holds nested metric objects, and the field name depends on whether the surface is measured in conversations or in sessions.

| Object in the row | Count field |
|---|---|
| `chat_metrics` | `distinct_conversation_connector_used_count` |
| `chat_cowork_unified_metrics.chat` | `distinct_conversation_connector_used_count` |
| `claude_code_metrics` | `distinct_session_connector_used_count` |
| `cowork_metrics` | `distinct_session_connector_used_count` |
| `office_metrics.excel`, `.outlook`, `.powerpoint`, `.word` | `distinct_session_connector_used_count` |
| `chat_cowork_unified_metrics.sessions` | `distinct_session_connector_used_count` |

**4. Allow for a missing object.** `chat_cowork_unified_metrics` covers use recorded while members had Chat and Cowork unified (Cowork's features inside claude.ai chat) turned on. It is omitted from the response where that feature is not available, and a count inside it is null in date-range mode (`starting_date`/`ending_date`) when it cannot be computed.